**Do I need to log in again every time my admin token expires?**

*Long session editing federation rules through the Claude Admin API. Going through the full `ant` login on every 401 is getting old.*

Try the cheaper step first. The `org:admin` tokens that you get from an interactive `ant` CLI sign-in are short-lived, so 401 responses during a long session are expected. Rerunning the export refreshes the token in your shell:

```bash
export ANTHROPIC_AUTH_TOKEN=$(ant auth print-credentials \
  --profile admin --access-token)
```

Go back to the login only if requests keep returning 401 after that. Repeat the same `ant auth login` command that you used originally, whether it had `--admin` or `--scope "org:admin"`, and then run the export once more so that the shell holds the new token.